**Worked example: an MCP server asks Claude Code for another scope**

Priya is signed in to a remote MCP server from Claude Code. Partway through her session a tool call is refused, and she sees a message of this form:

```text
MCP server "<name>" needs additional permissions (scope: "<scope>") — run /mcp to re-authenticate
```

The server responded with HTTP 403 `insufficient_scope`, its way of asking her to authorize a scope, which is a permission attached to an OAuth token. She notices that her token already lists the named scope. That can happen, and the fix doesn't change: she runs `/mcp`, selects the server, and authenticates again from its menu.

Which scopes Claude Code requests during that sign-in depends on the server's settings. With `oauth.scopes` or `authServerMetadataUrl` set, Claude Code asks for the scopes from that setting. With neither set, it asks for the scope the server named. Priya has set neither, so the named scope is requested.

Her colleague Tomás configured `oauth.scopes` for the same server, and his list lacks the scope. Authenticating again would request the scopes on his list, so he adds the missing one to `oauth.scopes` first.

Anyone on an older version would have seen different wording. In v2.1.273 this refusal showed `needs you to sign in again`, until v2.1.274 changed it. Before v2.1.273 it read `MCP server "<name>" requires re-authorization (token expired)`, the same text then used for expired sign-ins, `headersHelper` rejections and `Authorization` header rejections.